An investigative reporter has mapped company directors and their holdings as a list of relationships. He wants answers built from that list alone, each pointing to the lines that back it, so his editor can check them.

The Claude Cookbook knowledge graph guide grounds answers with a three-part prompt. An instruction restricts the answer to the graph and asks for citations. The serialized triples, one `(source) --[predicate]--> (target)` edge per line, follow inside `<graph>` tags. The question comes last. In Python:

```python
prompt = f"""Answer using only the knowledge graph below. Cite the specific edges that support your answer.
<graph>
{graph_context}
</graph>
Question: {question}"""
```

Here `graph_context` is the string of triples and `question` is the reporter's question. The guide sends this prompt to `claude-sonnet-5-5` as a single user message through `client.messages.create` in the `anthropic` SDK.